**Finding the ID needed to resume a session**

Resuming a conversation in the TypeScript Agent SDK requires its session ID, and that value arrives with the response itself. No particular message type has to be waited for: the ID can be taken from whichever message is received, through `msg.session_id`. With `query()`, the loop runs over the query's messages. On Agent SDK 0.2.x, the V2 session API (removed in 0.3.142) loops over the stream of a session instead:

```typescript
let sessionId: string | undefined;
for await (const msg of session.stream()) {
  sessionId = msg.session_id;
}
```

Here `session` is the object that `unstable_v2_createSession` returned.